**Wrong answers from a Claude model are still billed**

Every call to a Claude model is billed, whether or not the answer is right. A fair cost comparison has to carry the price of a model's misses over to the tasks that it finished. In Claude Academy's August 2026 demo eval, Claude Haiku 4.5 completed 42 of 50 tasks, so its $0.0380 total for the run was divided by 42 and not by 50. Dividing by completed tasks instead of calls gives the cost per completed task.